A reading interventionist likes the leveled materials Claude built but wants one more support added for the students working below grade level. The other two groups' sheets should stay as they are.

For a request like this, Anthropic's k12-lesson-differentiation skill (anthropics/k12-teacher-skills repository) tells Claude where the edit belongs. A change aimed at one tier goes in that tier document's blocks within `differentiation.json`, the baseline file for the set. Claude never makes it by forking shared content, which is written once so that the tiers cannot drift. The edit must also keep two things from the subject's reference file. One is the R4 rules, which cover below-level scaffolds and include a density cap. The other is the R7 fade pattern, from the rule on within-level progressive scaffolding. The added support has to fit within both.